**Setting auto mode from a repository's settings on a self-hosted runner**

*I committed `defaultMode` set to `auto` in our repo's `.claude/settings.json`, but self-hosted sessions don't start in auto mode. Why not?*

A checked-out repository can't grant itself auto mode, the permission mode in which a classifier model reviews actions before they run. In Claude Code self-hosted environments (public beta on Team and Enterprise plans), a `defaultMode` of `auto` is honored only from the image-wide or user-level settings file. The `settings.json` in the runner image's `~/.claude/` serves as the user-level baseline.

Pin auto mode only on an environment whose session containers run with default-deny network egress and the rest of the deployment hardening in place, because routine tool calls, including `Bash` network requests, run without a human in the loop.